**List chats returned a 503 for a whole page. Can one bad chat do that?**

It can. The Claude Enterprise Compliance API returns each chat's user-set tags (key-value labels such as a cost code) in a `tags` object. When the API can't read a chat's tags, the request returns a 503 error. On List chats, a single chat with unreadable tags is enough to fail the entire page of results, so you don't receive the other chats on that page either. Get chat messages also returns `tags` and responds with a 503 in the same situation.

Handle it by retrying the request with backoff, the same treatment the Compliance API prescribes for a 500 Internal Server Error.